Someone who opens a forum thread is looking for help or offering feedback, which makes direct engagement possible. Writing a new community post signals active engagement along with a question or an idea, while replying or reacting to an existing post marks participation in the community. These are 2nd-party community signals as defined in signals-guide.md, the reference on signal types that the Common Room plugin provides for its account-research skill.